**A pre-creation review for an Organization Admin**

An Organization Admin who is about to create a customer-linked workspace on Claude Platform has two things to read first: the list of what Enterprise Frontier Safeguards (EFS) changes, and the EFS rule against protected health information. The timing matters because at least one change on that list has no way back. The feature that EFS enables permanently for the workspace is Access Transparency.